**Q: I've run our Claude Enterprise org for a while, and I always thought you had to choose: make someone an Owner, or control which models and connectors they use. Was I right about that?**

You were right about how it worked before October 20, 2026. Custom roles are what govern a member's models, connectors, and features, and Owners skip custom roles. Making someone an Owner gave them admin permissions but took them out of those limits, so it was one or the other. Owner access, announced in beta for Claude Enterprise on that date, removes the trade-off. It gives a custom role an Owner's admin permissions while the role keeps governing models, connectors, and features.